Inference provider hosts are the destinations that Claude Desktop on third-party (3P) needs for whichever provider is configured, and the perimeter firewall has to allow them. A provider can have several hosts, some for purposes such as authentication. Conversation content goes to the one whose purpose is model inference. When the provider is a gateway, that's the host of the URL set in `inferenceGatewayBaseUrl`.